**Choosing a component by who triggers it**

When building a Claude Enterprise plugin (a package that extends Claude for an organization's members), it helps to ask what sets each piece in motion. If a member should start a saved prompt by typing `/` plus a name, the right component is a command. If Claude should pull in instructions and files once a task calls for them, that is a skill. If Claude should be able to pass a portion of the work to a helper assistant that follows separate instructions, the plugin needs an agent.